**Steps to graduate a plugin from a pilot group to everyone?**

*Claude Enterprise Plugins API. Is one call enough?*

Plan on two. First set the organization-wide installation value, then remove the pilot group's setting:

```
POST /v1/organizations/plugins/{plugin_id}/installation_settings/{target}
DELETE /v1/organizations/plugins/{plugin_id}/installation_settings/{target}
```

The second call matters because, on an organization-owned plugin, a group's setting replaces the organization-wide value for that group's members and is not added to it. Suppose the organization-wide value is now `required` (installed, cannot be removed) while the Pilot group still holds `available` (installable on request). Pilot members get `available`, even though `required` applies to members outside any group with a setting. Once the Pilot setting is gone, those members get `required`, unless another group of theirs holds a setting for the plugin.